**Reordering a roadmap and showing the difference**

A before/after comparison is what a user should see once Claude reorders roadmap priorities. Claude is instructed to open by asking what changed: new information, a strategy shift, a resource change or customer feedback. Where it helps, a prioritization framework is applied, meaning a method for ranking or sorting initiatives, such as RICE, MoSCoW, ICE or value-vs-effort. This sequence is the reprioritize operation of the roadmap-update skill in Anthropic's Product Management plugin.